**Decision guide: what to check first in a faulty DCF spreadsheet**

Anthropic's anthropics/financial-services repository includes a troubleshooting guide for discounted cash flow (DCF) models in the dcf-model skill of its model-builder agent plugin. The guide is organized by symptom, and three of its symptoms are set out here as questions.

**Does a cell read #VALUE!?** The guide's diagnosis is that a calculation has received the wrong data type, specifically text instead of a number. Go through the inputs and verify that every one is formatted as a number.

**Is the implied share price far too low?** Four things need a look, according to the guide. Verify that net debt versus net cash is correct. Check whether WACC, the weighted average cost of capital, is too high. Review the projections for excessive conservatism. Consider whether the terminal growth rate is too low.

**Does the consolidation column stay unchanged when the scenario is switched?** The guide files this under "Case Selector Not Working", the case selector being the cell that chooses the scenario. Its value should be 1, 2, or 3. The INDEX/OFFSET formulas should point to the correct row range and to the selector cell. References to the selector should be absolute, written in the style of `$B$6`.

These symptoms lead to different parts of the model. For #VALUE! the guide directs attention to how inputs are formatted, for a low price it directs attention to net debt or net cash and to the valuation assumptions, and for a frozen consolidation column it directs attention to the selector cell and the formulas that read it.